A harmless check can turn into real outbound calls and lost files through one mistake in self-hosted Claude Managed Agents. If the backup that you're testing contains unfinished turns, a server started on the test copy runs them again and calls your inference provider and MCP servers. Where the Files API is in use, your stored files could be deleted too. The mistake is starting a server on the second database, the one with the `_restored` suffix. Load the backup there, look for errors, and delete the database.